# Design note: interpreting the flags on exported text blocks

In the Claude Compliance API, Get chat messages (`GET /v1/compliance/apps/chats/{claude_chat_id}/messages`) returns text as blocks of type `text`. Two boolean fields on these blocks say how the text relates to the original conversation, and a transcript viewer has to read each one in the right direction.

**`added_as_context`.** A true value means the block was added to a human message as context for the assistant, and the user did not type it in the message box. The reverse inference fails: false does not mean that the user typed the text. The field is always false in three places, namely the last text block of a message, assistant messages, and messages sent before 2026-10-09. A viewer can label true blocks as added context, but it cannot label false blocks as typed by hand.

**Empty context blocks.** The wording of the app's own notes for the assistant is not exported, so a block of that kind arrives with an empty `text`:

```json
{
  "type": "text",
  "added_as_context": true,
  "text": "",
  "thinking_redacted": false,
  "truncated": false
}
```

Other added text is exported, and it can include content that the user or their app chose. Messages sent before 2026-10-09 differ, since their notes are exported in full.

**`thinking_redacted`.** This field is true when content enclosed in the assistant's internal-reasoning tags, or the tag markup itself, was taken out of `text` during export. Here a false value is informative, because such removal never occurs with the field false. On human messages the field is always false.